**No pre-flight check exists for delayed async results on a thread**

Code that would like to ask "will this stored conversation accept my async tool's late result?" before sending has nothing to query. The Claude Messages API message threads beta (`message-threads-2026-08-12`) offers no API to list or read a thread, and some threads refuse late results entirely. The workable design is to send the continue request and react to what comes back. Refusal of this kind shows up in one way only: a 404 whose error code is `thread_not_found`.